During code review of a tabletop-game rules referee, a teammate asks which beta headers the HTTP client really needs. The referee runs on Claude Opus 5.6 and changes its instructions, tools, reminders and effort while a game night's chat goes on, without losing the prompt cache.

The Claude API gates these mid-conversation changes separately:

- New instructions in a plain `{"role": "system", "content": "..."}` message need no beta header.
- Adding or removing tools through `tool_addition` and `tool_removal` blocks needs `mid-conversation-tool-changes-2026-07-01` or `inline-tools-2026-09-15`.
- A one-turn reminder, a system message with `clear_at: "next_user_message"`, needs `mid-conversation-system-clear-at-2026-08-21`.
- An effort change through an empty-content system message carrying `output_config` needs `mid-conversation-output-config-2026-07-01`.

A referee that only announces house rules can ship without any beta. One that uses all four forms sends three headers. Claude Opus 5.6 supports every form, but model support differs by form and should be checked before changing models.